The ZDR (zero data retention) status of outcomes in Claude Managed Agents is "Not eligible." Outcomes are the beta feature that lets a session iterate toward a defined result under a grader's feedback. The status comes with a single exception: self-hosted Managed Agents under Legacy ZDR. Outside that case, outcomes do not qualify for ZDR. A related detail is that sessions hold state, with transcripts kept until the developer deletes them.